**Why does reopening a named worktree in Claude Code sometimes reset it to main and sometimes not?**

Claude Code reopens an existing `--worktree` name at its old tip or resets it to the default branch. Resetting requires the default `"fresh"` value of the `worktree.baseRef` setting, plus all of these:

- The sandbox isn't restricting file writes in your session, and neither the worktree's nor the main checkout's `.claude` settings files enable it.
- Git reports no uncommitted changes or untracked files (gitignored files don't count).
- The worktree is still on the branch Claude Code created.
- It has no commits of its own, or its work was merged: remote branch deleted, non-merge commits already on the default branch.

Other cases also skip the reset, such as when Claude Code can't verify the worktree's state or the name is a pull or merge request reference.